"Is it working or not?" asks the lead of a team building a knitting pattern assistant. A week ago they marked their long glossary of stitch abbreviations for reuse across Claude requests, and nobody has evidence either way beyond a feeling that replies look the same.

The evidence is in each response. When a request uses prompt caching in the Claude Java SDK, `response.usage()` is the object to check. It has two relevant methods: `cacheCreationInputTokens()`, for input tokens that went into creating the cache, and `cacheReadInputTokens()`, for input tokens read from it.

```java
Message response = client.messages().create(params);
System.out.println("created: " + response.usage().cacheCreationInputTokens());
System.out.println("read: " + response.usage().cacheReadInputTokens());
```

Here `params` is the request whose glossary block carries a `CacheControlEphemeral`. Sending it repeatedly and logging both values shows the team whether later calls are hitting the cache.